"Library defaults, not plant data" marks an operation that was timed on Fusion's default cutting data and therefore dropped to rung 4, the lowest rung of the hours ladder. Data from the plant's own table or named Fusion tool library avoids that demotion, as does data the estimator types in during the run and has recorded. The three cases are `fusion_default`, `plant_library` and `estimator_entered`, and in each the tool goes in first and feeds last, followed by a read-back. They are the values of `cutting_data_basis` in the quote-build skill of the Claude for Manufacturing plugin.